Traffic class, not API key, is the boundary that separates Claude workloads in a cost audit. A traffic class is a distinct workload: an interactive path and a nightly job are two classes even when both authenticate with the same key. Each class gets its own cost profile, its own ranking of cost levers and its own validation. Cost per task is calculated within a class, since a figure blended across classes means nothing.